To find out whether a newly deployed link between claude.ai and a private Model Context Protocol (MCP) server works, send the test through Claude itself. Opening the connector URL in a browser or calling it with `curl` won't serve as a test, because nothing other than Claude can send requests to that address. The restriction applies to the tunnel domain of a Claude Enterprise MCP tunnel, the hostname that looks like `abc123.tunnel.anthropic.com`.